Halfway through building a car-repair estimator, a developer notices that it handles one parts lookup and then stalls. The code sends only the lookup result in a fresh request and never checks whether Claude wants another one.

Client tool use on the Claude API is a loop. When a response's `stop_reason` is `tool_use`:

1. Run the tool that each `tool_use` block names, passing its `input`.
2. Build a new request that keeps the earlier messages and appends the response's `content`, unchanged, as an `assistant` message.
3. Append a `user` message holding a `tool_result` block for each call.
4. Send it with the same `tools` as the first request.

Claude continues its response from those results. If the new `stop_reason` is `tool_use` again, for instance because brake pads led to a labor-rate lookup, the estimator repeats all four steps.